An attach request that carries `transcripts_storage` can be refused with a 400 error. The attach request is the Admin API call that sets a workspace to use customer-owned storage under Enterprise Frontier Safeguards (beta). A failed check changes nothing, so a `safeguards_storage` sent in the same request stays unattached too. Whatever the reason for the refusal, you can send that request again with `transcripts_storage` left out. If Anthropic accepts the shorter request, the workspace gets `safeguards_storage` only. If it answers with `transcripts_storage_required`, use a bucket that can receive Transcripts and Safety Cases or contact your Anthropic account team.